A finance manager asks the company's AI agent a revenue question in chat, while an engineer asks it from a code editor. They get different numbers and bring the mismatch to the platform owner.

Anthropic's data team treats this as unacceptable: the same analytics skill (the markdown instructions Claude reads on demand) must give the same answer in Slack, in the IDE, in a dashboard tool and in standalone agent sessions. Its method is one canonical source, the data repo, with changes synced automatically. On merge, the skill syncs to a plugin marketplace for IDE users and to cloud-storage blobs for hosted apps that read a single file, and it is served directly as resources over MCP. The team also designed for portability from the start by avoiding hardcoded repo paths and surface-specific namespaces.